**What happens to an uncaught exception from, say, a timeout inside one of my browser driver's members?**

The run survives it. In the SDK browser toolset (beta), an exception that's neither `ToolError` nor `ToolsetUsageError` becomes an error result. Claude reads `ClassName: message` from the Python SDK, or `Error: message` from the TypeScript SDK, and the run continues.

The drawback is that you didn't choose the wording, and the SDK doesn't hide local paths in that text. To decide what Claude reads, catch exceptions inside the member and raise `ToolError` (throw it in TypeScript) with a message you wrote, such as "The page didn't finish loading."